**Continuing versus branching a Claude Agent SDK session**

Picking a stored session back up and branching a session are distinct operations in the Claude Agent SDK, each with an option of its own. Branching is requested with `fork_session` in Python's `ClaudeAgentOptions` or `forkSession` in TypeScript's `Options`. Continuation goes through `resume`, a one-word field that is spelled identically in the two languages.